A webhook subscription that never expires is offered explicitly in the MCP Events Extension (SEP-3415, Final, created 2026-10-05), on the reasoning that a one-year time-to-live is practically unlimited anyway. Granting one binds the server to keep durable state, to collect subscriptions based on failure, and to expect no unsubscribe from the client. The server may grant it and is not required to, since its grant is authoritative. A client asks for this lifetime by subscribing with `ttlMs: null`.